A developer at a film production company screens script uploads on claude.ai. A week after one upload was refused, a producer asks which file it was, and the developer expects the check's own records to name it.

They won't. File checks are a beta part of Inference hooks for Claude Enterprise organizations, covering some uploads on claude.ai. They send a file frame (the file's metadata and sensitivity labels, plus the whole file only if an Owner turns on **Send file content**) to the organization's AI security server for an allow or deny verdict. After the verdict, a file check keeps no copy of the file or its file frame. Its own records hold no file name, label or content, and a refused upload isn't stored.

Any such details the developer wants later have to be noted by the company's own server while it handles the frame.